**Troubleshooting: a Claude Enterprise member still has a feature after a custom role was changed**

**Symptom.** You turned a capability off in a custom role on a Claude Enterprise plan, or deleted the role, and a member can still use the feature.

**Cause 1: the edit hasn't arrived yet.** After you click a role in Organization settings > Roles, change it, and click "Save role," the update can take up to 15 minutes to reach the members of its assigned groups. A browser refresh may also be needed.

**Cause 2: a different role grants the feature.** Members in several groups hold the union of all their roles' permissions, so switching something off in one role can't take away a grant from another. Deletion follows the same logic: "Delete role," in the role's menu, strips its permissions from every group that had it, but members keep any permission that another role in their chain also grants. Mobile app restrictions are the exception to the additive rule, since one restricting role is enough to enforce them.

To find the granting role, select "View effective role" from the "⋮" menu on the member's row in Organization settings > Members. On its Capabilities tab, each item carries a "Granted by [role name]" label. The Permissions and Connectors tabs show effective levels with their granting roles. Nothing can be changed in this view, so edit the roles assigned to the member's groups instead.

**Cause 3: the member isn't governed by custom roles.** If "View effective role" is missing, the member either isn't set to "Custom" or has no custom role through a group. Users, Admins, Owners, and Primary Owners take their permissions directly from those built-in roles.